Managing Claude Managed Agents on Amazon Bedrock from Terraform changes both the provider block and the resource names. The block for the beta `anthropics/anthropic` provider sets `platform = "bedrock"`, `aws_region` and `aws_account_id`, and omits `organization_id`. Terraform should run as an IAM role, not an IAM user, and the provider stops if `AWS_BEARER_TOKEN_BEDROCK` is set. Such a configuration uses only the Bedrock types, so an agent becomes `anthropic_beta_bedrock_agent`, a memory store `anthropic_beta_bedrock_memory_store` and a memory `anthropic_beta_bedrock_memory`.